**Q: Our business leads worry that a litigation hold will stop them from talking about the project at all. As I understand it, the claude-for-legal template still lets them do their jobs. Is that right?**

Yes. The default hold notice in the litigation-legal plugin's legal-hold skill says: "You may continue to discuss the underlying business subject matter with colleagues as needed for your work, but do not discuss this legal notice, the litigation, or legal strategy."

Work conversations about the project can carry on, while those three topics are off limits. There is one further restriction on circulation: recipients are told to coordinate with the named legal contact before sharing the notice with direct reports or IT. Questions about the notice or about preservation obligations go to that legal contact as well.